A supplier changed its name, and a purchasing clerk has been retyping the old name cell by cell in an order sheet she keeps in Claude.

Find and replace in Claude Sheets does this faster. Claude Sheets is the spreadsheet built into Claude, in beta on Pro, Max, Ultra, Team, and Enterprise plans. She presses Ctrl+H, or Cmd+Shift+H on Mac, to find and replace text in the current tab or in the selected cells. Selecting one column first keeps the change within those cells.

Some cells will not update this way. Formula results, dropdowns, and checkboxes can't be changed with find and replace, so a supplier name shown in a dropdown or produced by a formula stays as it was.

For other shortcuts, she selects a cell and presses Ctrl+/ (Cmd+/ on Mac) to see the full list.